Two co-founders of an invoicing app disagree on whether the uncommitted cleanup of `CLAUDE.md` made the file lighter for Claude. One points to deleted lines, the other to a newly added table. A token comparison against the last git commit settles it.

The Claude API's `count_tokens` endpoint is stateless, so the script needs both texts. Python's `subprocess` module fetches the committed copy through `git show HEAD:CLAUDE.md`, the working copy is read from disk, and a helper built on the Anthropic Python SDK counts each:

```python
from anthropic import Anthropic
import subprocess

client = Anthropic()
def count(text: str) -> int:
    return client.messages.count_tokens(
        model="claude-opus-5-6",
        messages=[{"role": "user", "content": text}],
    ).input_tokens

before = subprocess.check_output(["git", "show", "HEAD:CLAUDE.md"], text=True)
after = open("CLAUDE.md").read()
print(count(after) - count(before))
```

A negative number means the edit saved tokens. The figure applies to `claude-opus-5-6`; counts are model-specific, so pass the ID that inference will use.